A label such as `zoom-mcp:recordings_list` in an MCP (Model Context Protocol) client's interface is a namespaced form, which some clients produce by putting a prefix in front of the server's tool name. The authoritative form is the raw name, according to the Zoom plugin's `zoom-mcp` skill in anthropics/knowledge-work-plugins. For the main Zoom MCP server, the current raw names are `recordings_list`, `get_recording_resource`, `search_meetings` and `get_meeting_assets`.